`auto_mode_unchecked` is a boolean field of `ToolPermissionContext`, the object passed to tool permission callbacks, and it requires Python Agent SDK 0.2.194 or later.

```python
auto_mode_unchecked: bool = False
```

It is `True` when Claude Code asks the app in place of auto mode's safety check. The app should then show a person the `decision_reason` text and say that auto mode didn't check the call. In this situation a `PermissionResultAllow` result covers only that one call, because Claude Code drops any `updated_permissions` that the callback returns.